Silent dropping of Claude Haiku 5.5 thinking blocks means that the Claude API removes these reasoning blocks from a request and returns no error. Two cases of it matter when migrating:

- **Wrong account:** the sender is neither the account that produced the block nor an account linked to it.
- **Older model:** the request targets Claude Haiku 4.5, which can't read Claude Haiku 5.5's thinking blocks.

In both, the model handles the request without that reasoning.